**Q: News articles are in a pandas DataFrame. How do I load them into MongoDB for a Claude RAG chatbot? Loop over the rows?**

No row loop is needed. The Claude Cookbook tutorial "How to build a RAG system using Claude and MongoDB" (March 2024) ingests the data as one batch operation in Python with PyMongo:

```python
combined_df_json = combined_df.to_dict(orient="records")
collection.insert_many(combined_df_json)
```

Here `combined_df` is the DataFrame of tech news articles with their VoyageAI embeddings, and `collection` is the target MongoDB collection. The first line converts the DataFrame into dictionaries, and the second inserts them in a batch. Those records then form the knowledge base that the RAG (retrieval-augmented generation) system searches for context to give Claude.